**Which models in the Claude app let me set effort, and how do I know what level to start with?**

The effort selector, which sets how much thinking Claude applies to a response, is available for Claude Fable 5.2, Haiku 5.5, Sonnet 5.5, Opus 5.5, Fable 5.1, Opus 5, Sonnet 5, Fable 5, Opus 4.7, Opus 4.6 and Sonnet 4.6.

With one of those models selected, the steps are:

1. Click the model name next to the send button.
2. Click "Effort."
3. Choose a level.

For a starting point, look for the label "Default" in that menu. Each model has its own recommended effort level, and "Default" marks it.